**Q: Multi-step tool calls with Claude: how do I know when it's done?**

Check whether Claude's latest response asks for a tool. If it doesn't, that response is the final answer and you can stop. If it does, run the requested tool, send the result back to Claude, and check the next response the same way. This is a conversation loop, and it continues until Claude stops requesting tools. The exit condition is what Claude asks for, not a set number of rounds. For "What day is 103 days from today?", the loop runs `get_current_datetime`, then `add_duration_to_datetime`, and exits on the third response, which contains no tool request.